Payments enter the books of a GmbH or UG solely as bookings drawn from bank statements when Claude works through this connector, and no transfer (Überweisung) is carried out. The limit is stated in the Claude marketplace listing for Legistry, the German formation, bookkeeping and tax service, which records payments from statements but does not send them.